A release manager's inventory script has to record which build of a proxy is installed on each server. She worries that running the program just to ask could open a port or fail on missing arguments.

With `srt-proxy`, the standalone HTTP proxy of Anthropic's Sandbox Runtime (srt), the check has no such effects:

```sh
srt-proxy --version
```

It prints one line on stdout, `srt-proxy <version>`, where the version is the package version, such as `1.2.3`, and exits 0. Given anywhere on the command line, `--version` is all that happens. No other flag is read or checked, no descriptor is opened and nothing is bound.

Her parser has to allow for the other spelling. `srt proxy --version`, with a space, is answered by `srt` itself, which prints the version alone, without the `srt-proxy` prefix.